Claude for M365 detects an Office crash, a force quit or a reload by noticing that a session ended with a step that never finished. Sessions with larger files end this way more often, and larger files also mean longer sessions. The risk climbs steadily as file size grows. There is no sharp threshold at which it suddenly jumps.